**Healthy cache reads with a few misses in batch jobs**

During a cost review of a Claude API application, usage data may show strong prompt cache reads overall alongside some misses among batch requests that ran concurrently. The right response is to change nothing. Good read performance means the caching setup needs no further work, and concurrency within a batch is an ordinary cause of misses. The term cache breaker is reserved for real faults, for example dynamic content placed above the breakpoint, and concurrent-batch misses are not among them.